# Configuration review: Claude Desktop SSH remote session settings

These are a reviewer's comments on a proposed rollout of managed Claude Desktop settings for SSH remote sessions.

**`sshHostAllowlist` lists aliases.** This setting is the list of SSH hosts that users may reach. The draft lists only the aliases that developers type, and an alias-only entry doesn't allow the host. Replace each alias with the `HostName` that the device's `~/.ssh/config` resolves it to. If a device still seems to apply another list, check which configuration source supplies its allowlist and whether it moved to an admin console organization.

**`sshTransport` is misspelled in one profile and `builtin` in another.** For hosts that need the device's OpenSSH client, an unreadable value produces the card "Ask your admin to correct the sshTransport setting". The value `builtin` produces "Ask your admin to change sshTransport from builtin to system-openssh".

**`sshClientPath` names the Git for Windows `ssh.exe` on every Windows device.** Pointing it at the absolute path of an `ssh.exe` that has `ssh-keygen.exe` beside it is a stopgap for devices that lack `ssh-keygen.exe`, until Win32-OpenSSH can be installed. Limit it to affected single-user devices and remove it from shared ones. Connections fail wherever the path doesn't exist. Under `system-openssh`, that `ssh.exe` also carries the connection and must meet the conditions for the Git for Windows client. Users need to quit and reopen the app after the change.

**The test plan connects to `localhost`.** Because `allowedWorkspaceFolders` restricts workspace folders here, testers will see "SSH to this device isn't available". The same goes for `127.0.0.1` and for a tunnel or port forward that ends on the device. Use a different host. A local session is the alternative, unless `disableDesktopLocalSessions` turns those off.